When a user mentions a previous conversation, Claude can look it up and read it in third-party (3P) deployments of Claude Desktop, an ability added on 2026-12-22 in v19.56994.1. An admin who wanted it off could list two tools in `disabledBuiltinTools`, at the price of also disabling the main chats of projects:

```
mcp__session_info__list_sessions
mcp__session_info__read_transcript
```

An individual user switches it off in Settings, under "Search and reference chats".